# Questions and answers: language servers in Claude Code

**I installed a code intelligence plugin. Why do I need to install anything else?**

The plugin connects Claude Code to a language server, the program that produces diagnostics for your code. You install that server's binary separately, and Claude Code launches it by command name from your `PATH`.

**The binary is installed, but the server still doesn't start. What should I check?**

Confirm that the binary is on the `PATH` of the terminal you start `claude` from. In that terminal, run a check such as:

```shell
which typescript-language-server
```

Once the binary is installed and found there, start a new Claude Code session.

**Why is `pyright` using so much memory?**

It indexes the whole project, and so do other language servers such as `rust-analyzer`. If the memory use is a problem, type `/plugin disable <plugin>` in a session to turn the code intelligence plugin off. You then rely on Claude's built-in search tools instead.

**My monorepo shows unresolved imports for our own internal packages. Is Claude Code misconfigured?**

No. A language server that isn't configured for the workspace can report internal packages as unresolved imports even though the errors aren't real. There is nothing to fix on the Claude Code side.

**Will those false diagnostics block edits?**

They won't. False positive diagnostics from the language server don't stop Claude from editing code.